**Our agent uses `multiagent_20261001` with an advisor on the Claude API. Can we reuse that config on Amazon Bedrock?**

Not as written. Amazon Bedrock supports Claude Managed Agents multiagent orchestration in beta, but `coordinator` is the only type its `multiagent` block takes. Both parts of your configuration are affected: `multiagent_20261001` isn't offered on Bedrock, and neither are advisor models, the models a primary thread consults for guidance. A `coordinator` agent can delegate to subagents that you list. It can't start workflow runs or define subagents itself. Although `coordinator` supports an advisor on the Claude API, that doesn't carry over to Bedrock. Claude Platform on AWS is a separate platform, and this restriction is specific to Amazon Bedrock.